**The Zoom Plugin: scope and purpose**

The Zoom Plugin is a partner-built developer plugin kept in the `partner-built/zoom-plugin` directory of the `anthropics/knowledge-work-plugins` repository on GitHub. It is organized around two kinds of content: workflows, each written as a `SKILL.md` file, and reference material about Zoom's developer products. A skill in this plugin is a folder under `skills/` whose `SKILL.md` file describes a workflow.

Alongside the skills sits a file named `AGENTS.md`. It is a cross-platform discovery file, meant for agent tools that look for a file by that name. It lists what the plugin can do and where its entry skills are.

That file names five primary capabilities:

1. **Choosing a surface.** The plugin helps pick the right Zoom surface for a given use case.
2. **Planning.** It plans integrations that span REST APIs, SDKs, webhooks, OAuth and MCP.
3. **Debugging.** It helps diagnose Zoom integrations that are broken.
4. **Building.** It helps produce focused implementations for six kinds of workflow: meetings, bots, chat, phone, contact center and virtual agent.
5. **Reference.** It supplies deep, product-specific material under `skills/`.

The first two capabilities apply before an integration exists, when a developer is still deciding what to use and how to shape it. Building and debugging apply once work is under way. The reference material sits in the same `skills/` tree as the workflows and supports them.